**Nervous about trying a dream on the store we've spent months building up. What's the worst case?**

The worst case for your existing memory is no change at all. A dream in Claude Managed Agents (a research-preview feature on the Claude API) reads a memory store and past session transcripts, and it never modifies the store it was given. Every merge, replacement and new insight lands in a second store, called the output memory store, whose ID shows up in the dream's `outputs` array.

That separation gives you a review step. Look through the output store once the dream is done, and if you dislike what Claude produced, discard it. Your months of accumulated entries remain in the input store as they were, whichever way you decide.